A game studio built a dozen experimental quest-writing agents during a jam week. A tools programmer now wants a Python cleanup script that removes the failed experiments and shows the edit history of the ones worth keeping, but he cannot find a removal call.

In Claude Managed Agents (beta), agents have no delete method. Python and TypeScript offer `client.beta.agents.create`, `retrieve`, `update`, `list` and `archive`; Go offers `client.Beta.Agents.New`, `Get`, `Update`, `List` and `Archive`. Retiring an agent means calling `archive`, which is permanent: the agent becomes read-only, new sessions cannot reference it, and no unarchive exists.

The script can enumerate agents with `client.beta.agents.list`, show each one's versions with `client.beta.agents.versions.list` (Go: `client.Beta.Agents.Versions.List`), and call `client.beta.agents.archive` only on those the studio will never start a session with again.